A procurement analyst is wary of buying software licenses that sit unused after the first month. Before approving an AI tool, he wants an example of how much of a large technical workforce actually opens it daily.

Anthropic's case study of Doctolib, the European healthcare platform, reports that figure. At the time of the case study, about 90% of Doctolib's roughly 900 tech and product staff used Claude every day. The group counted includes product staff as well as technical staff, and both numbers are approximate. The case study adds that Claude Code remained the most-used AI tool in Doctolib engineering. This level of use came after a pilot with 30 engineers and a rollout of Claude Code to the whole development team, in which engineers onboard themselves in under five minutes.